A developer at a property management firm recorded herself logging a maintenance request so that Claude could repeat it later. She wondered whether to save the clicked element's address in the page or the pixel position, and what happens on a colleague's smaller screen.

Anthropic's May 13, 2026 article "Best practices for computer and browser use with Claude" saves both on purpose. In its demonstration-recording pattern, called "Teach Mode" in Claude in Chrome, each workflow step (one recorded action) holds a selector and coordinates. Selectors are more robust to layout changes, and coordinates give Claude a visual fallback when selectors break. Viewport dimensions are stored so coordinates can be scaled when playback and recording environments differ. The advice covers the Claude 4.6 family and Opus 4.7.

```python
selector: Optional[str] = None           # CSS selector or XPath
coordinates: Optional[dict] = None       # {"x": int, "y": int}
viewport_dimensions: Optional[dict] = None  # {"width": int, "height": int}
```